**Managing workspace rate limits from code**

*We provision Claude Platform workspaces with scripts. Can rate limits be handled programmatically? Also, does the API reject a value that's above our org limit?*

Use the Rate Limits API. It reads your current rate limits for both the organization and its workspaces, and it sets rate limits on workspaces.

A workspace value above the organization's limit is not rejected. The API saves the number you sent, but it enforces whichever is lower, the workspace limit or the organization limit. A successful write therefore doesn't prove that the workspace can reach that rate. If your script needs to know the effective limit, have it read the organization's limit as well and take the smaller value.